Every month, the assistant controller at a construction company loses days because some tasks start before the ones they depend on are finished, and nobody can say what is holding up the books. The close-management skill in the Finance plugin for Claude addresses this. It manages the month-end close process with task sequencing, dependencies and status tracking. Sequencing sets the order of the work, dependencies show which tasks wait on others, and status tracking shows where each one stands. The skill is used when planning the close calendar, tracking close progress or identifying blockers. He can turn to it before month end to plan the calendar and again during the close to see what is stuck. Qualified financial professionals should review the plugin's outputs before use in reporting or filings.